Take the Claude API's nine models for the compaction and preserved thinking beta, which keeps thinking valid in turns after an API-written summary, and remove the two Mythos models. Seven remain: Claude Haiku 5.5, Claude Sonnet 5.5, Claude Sonnet 5.6, Claude Opus 5.5, Claude Opus 5.6, Claude Fable 5.1 and Claude Fable 5.2. Those seven are what the Messages API supports for this beta on Claude Platform on AWS.